**Claude Security from preview to public beta**

Claude Security is Anthropic's product that scans code, validates what it finds, and generates patches. Anthropic's page for the webinar "Claude Security: Putting Claude to Work for Defenders" refers to several stages in the product's history.

**Origins.** By Anthropic's account, the work on Claude Security is connected to the company's safety research. Anthropic also says that it chose to place these capabilities with defenders first.

**Preview.** Hundreds of teams worked with Claude Security during a preview. Anthropic says that this period taught it lessons about detection quality, about moving faster from finding to fix, and about turning scans into ongoing coverage.

**Public beta.** The webinar page gave the product's status as public beta, and it named Claude Enterprise customers as the group the beta was for.

**The webinar.** Offered on demand, the session features a demo that follows Claude Security from the first scan to a validated finding and then to a targeted patch worked through in Claude Code. Its agenda also includes "Why Anthropic built this" and "What we learned in preview", which cover the origins and the preview described above. A Q&A with the people who built Claude Security follows, open to deployment, integration, and roadmap questions.